# Worked example: reading the trace of a multi-slide build

A user signed in to Claude for PowerPoint with a Claude account asks for three new slides. That sign-in lets Claude build several slides at once with the `delegate_slides` tool, which hands the work to slide workers. The user's Claude Enterprise organization sends the add-in's traces to a custom OpenTelemetry collector.

The main conversation's model call appears as `agent.stream` under the root span `agent.query`. The workers' model requests do not, because requests that tools make by themselves are `agent.subagent_stream` spans.

Every tool call that the add-in runs or refuses for a worker gets an `agent.tool_execution` span whose parent is the `delegate_slides` span. These spans lack `tool.accept_decision`, since a worker's call never asks for approval. The single decision covering the workers' edits is on the `delegate_slides` span.

**Worker 1** succeeds. Its `tool.output` holds the text that the worker received, without pictures, and the span has no `tool_run` event. The duration includes any wait behind the worker's earlier edits and checks of that slide.

**Worker 2** names another slide. The add-in refuses the call, and `tool.error_type` is `blocked`. Naming a tool outside the worker's set would have produced `unknown_tool`.

**Worker 3** starts a web search. The worker is stopped when that reply arrives, and the call has no span. A web fetch, tool search or code execution ends the same way.

Calls that the add-in drops without running also leave no `agent.tool_execution` span. A call is dropped when it is in a reply cut off at its length limit, when it arrives after the worker's last look at its slide, after Stop, or after the worker's time limit, or when its reply also holds a tool that the model provider runs.